A nurse-scheduling assistant works out a roster through several calendar lookups. When the manager replies "swap Dana to Thursday," the app sends only the visible messages as history, having discarded everything else to keep its database tidy. The developer assumed that the reasoning behind the roster ends with the turn.

With thinking on the Claude API, it doesn't have to. Responses include thinking blocks, which carry a summary of the work Claude did before answering. Store them and send them back unchanged with the conversation. This is required during a tool loop and recommended in other turns, because the models that keep earlier blocks use that reasoning.

The inventory agent in Anthropic's example "Build an agent that thinks across tool calls" retains its reasoning across turns. If the app switches models, the API drops any block that the new model can't read and doesn't bill it.